**Decision guide: matching your problem to the topics in "Getting more out of the Claude Platform"**

Developers deciding whether to watch the recording of the Code with Claude session "Getting more out of the Claude Platform" can start from the problem they have. Anthropic announced the session around three goals: lower cost, managed context and higher intelligence.

**Your agent runs for a long time and its context keeps growing.** Look for three named capabilities: tool search, programmatic tool calling and compaction. Anthropic's session description grouped them together, promising that attendees would "learn to keep context lean for long-running agents" with them.

**You want more intelligence and cost matters.** The relevant topic is the advisor strategy. Anthropic described it as the cost-effective route to boosting intelligence, and the session set out to show attendees how to use it.

**You want a standard to compare your prompt caching against.** Prompt caching was also on the agenda, and the session was billed as demonstrating what great use of it looks like.

**You prefer seeing features run to reading about them.** The session was built on live demos, and Anthropic's stated purpose was to show how to put its "latest platform capabilities to work." The word "latest" refers to the platform as it stood when the session was given.

Counted together, the agenda covered five capabilities. Three were aimed at lean context in long-running agents (tool search, programmatic tool calling and compaction), one was aimed at intelligence (the advisor strategy), and the remaining one was prompt caching.